Adding new items to a Shortcut workspace from Claude falls to a group of nine tools. For stories there are `create_story`, `create_story_comment`, `create_story_checklist_item` and `create_story_link`, while epics have `create_epic` and `create_epic_comment`. A doc, an iteration and a label each have one tool: `create_doc`, `create_iteration` and `create_label`. All nine appear in the tool list of the Shortcut plugin in the Claude marketplace.